**Q: My laptop is signed in to our Bedrock AWS profile and Claude Desktop works locally. If I start an SSH remote session, does my laptop's login carry over to the server?**

No. In SSH remote sessions of Claude Desktop on 3P (third-party inference) that use an Amazon Bedrock named profile, Claude Code signs in on the host, meaning the remote machine, and not on your device. Each host needs an AWS profile with the same name as the one set in `inferenceBedrockProfile`. If your organization's profile is called `claude-desktop`, every host needs a `claude-desktop` profile too. When that profile requires a sign-in, you sign in to it on the host.